**Q: What do I need to run the Claude Cookbook content moderation notebook, and what will it cost me?**

The notebook for "Content policy enforcement with Claude" needs Python 3.10+ and an `ANTHROPIC_API_KEY` set in your environment or a `.env` file. Setup looks like this:

```python
%pip install -U "anthropic>=2.0.0" python-dotenv

from dotenv import load_dotenv
load_dotenv()
from engine import evaluate, validate_document
from pipeline import compile_policies, compile_single_rule, extract_fields
```

`engine.py` and `pipeline.py` sit next to the notebook and are available on GitHub. The API calls are real: expect roughly 10 to 15 minutes and about a dollar with the defaults, and double that with `RUN_FULL_EVAL=1`. The committed outputs come from a full run, so you can read along without running anything.